**After fixing a text overflow in the deck, rerunning just `pdftoppm` is enough to refresh the previews in the pptx skill's workflow, isn't it?**

It isn't enough. `pdftoppm` reads `output.pdf`, so the PDF must be regenerated from the edited `.pptx` before `pdftoppm` can reflect the changes. For that reason the pptx skill in Anthropic's anthropics/skills repository tells Claude to rerun all four image-conversion commands after fixes:

```bash
python scripts/office/soffice.py --headless --convert-to pdf output.pptx
rm -f slide-*.jpg
pdftoppm -jpeg -r 150 output.pdf slide
ls -1 "$PWD"/slide-*.jpg
```

The first line rebuilds the PDF from the corrected deck through LibreOffice. The remaining three clear the stale images, render fresh JPEGs and print their absolute paths for the view tool.